How does Go code print the headers that came back with a Claude message? Declare a `*http.Response` variable first, make the call as usual, then read `Header` (or `StatusCode`) from the variable. In the Anthropic Go SDK, the link between the call and the variable is the request option `option.WithResponseInto`.

```go
var response *http.Response
message, err := client.Messages.New(ctx, anthropic.MessageNewParams{
	MaxTokens: 1024,
	Messages:  messages,
	Model:     anthropic.ModelClaudeOpus5_6,
}, option.WithResponseInto(&response))
if err != nil {
	panic(err)
}
fmt.Printf("%+v\n", message.Content)
fmt.Printf("Headers: %+#v\n", response.Header)
```